**I've evaluated a few CRM integrations. My understanding is that the Wealthbox connector has separate lookup tools for a deal, its pipeline and its stage. Is that so, and what else can it fetch?**

Yes. The Wealthbox connector's listing in the Claude marketplace shows `GetOpportunity`, `GetOpportunityPipeline` and `GetOpportunityStage` as three distinct tools. They are among twelve listed retrieval tools whose names start with Get. Client and calendar records are covered by `GetContact`, `GetNote`, `GetEvent` and `GetMeeting`. For a firm's custom data there are `GetCustomFieldValue`, `GetCustomObject` and `GetCustomObjectType`. The remaining two are `GetProject` and `GetRepeatingTask`. According to the listing, Claude works directly against the firm's live data in Wealthbox, a CRM built for financial advisors and wealth management firms.